**Two compile errors in a row on the same property**

First the compiler rejected a type name, and after a quick fix it rejected the assignment itself. The developer of a coastal weather briefing app had only tried to break Claude's instructions into a tone paragraph and a glossary of sea terms.

He had hit both traps of block-form system prompts in the Claude C# SDK. The `System` property takes `MessageCreateParamsSystem?`, a union of `string` or `List<TextBlockParam>`.

1. `SystemTextBlockParam` does not exist. System blocks are ordinary `TextBlockParam` objects.
2. An array literal will not convert to `MessageCreateParamsSystem`. The implicit conversion requires the concrete `List<TextBlockParam>` type.

This version avoids both problems:

```csharp
System = new List<TextBlockParam> {
    new() { Text = toneRules },
    new() { Text = seaTermsGlossary },
},
```